**Q: How long do federated Anthropic access tokens last, and can I make them shorter?**

The lifetime is set on the federation rule, the Workload Identity Federation resource that binds your identity provider to a service account for Claude API access. Its `token_lifetime_seconds` setting defaults to 3,600, so a minted token lasts one hour unless you change it. Accepted values run from 60 to 86,400, meaning one minute at the low end and 24 hours at the high end. For a ten-minute token, set `token_lifetime_seconds` to 600 on the rule that your workload uses.